**User message type as the switch for thinking removal**

The type of user message controls what happens to thinking blocks (Claude's reasoning) on Claude Haiku 4.5 and, on platforms that still serve them, Claude Sonnet 4.5, Claude Opus 4.1, Claude Opus 4 and Claude Sonnet 4. By default in the Claude API:

- A tool result continues the turn in progress, whose thinking stays in the context and is billed as input.
- Any other user message removes the earlier blocks, and the prompt cache misses from the first of them.